Claude has just handed a contracts administrator two files in a chat: a standards guide describing how her firm reviews NDAs, and a set of written instructions. She now needs every future review to use them without attaching anything again.

A Project in Claude is where they belong, because Claude references a Project's materials automatically in each conversation within it. The setup takes four steps:

1. Create a new Project in Claude.
2. Upload the standards guide to Project knowledge.
3. Paste the instructions into the custom instructions field.
4. Optionally, add the firm's standard mutual NDA template for comparison reference.

After that, each review she runs inside the Project draws on the firm's standards. To see the result, she can upload an NDA and adjust any instruction that needs refining.